When a new Managed Agents session should have an uploaded file mounted at `/data.csv`, declare the file as a session resource in the create request. In the Anthropic Java SDK, the request goes to `client.beta().sessions().create(...)` and names an existing agent and environment by ID. The file travels through the builder's `addResource` method as a file ID plus a mount path, packaged in `BetaManagedAgentsFileResourceParams` from `com.anthropic.models.beta.sessions`.

```java
import com.anthropic.models.beta.sessions.BetaManagedAgentsFileResourceParams;

var mount = BetaManagedAgentsFileResourceParams.builder()
    .fileId(file.id())
    .mountPath("/data.csv")
    .build();

var session = client.beta().sessions().create(SessionCreateParams.builder()
    .agent(agent.id())
    .environmentId(environment.id())
    .asyncTools(BetaManagedAgentsSessionAsyncToolsEnabledParams.builder().build())
    .addResource(mount)
    .build());
```